Thomson Reuters built a comprehensive Retrieval-Augmented Generation (RAG) architecture with Claude, an approach in which the model's output draws on retrieved content, and applies it to tax and legal analysis. Anthropic's case study says the company processes complex contracts and tax documents by deploying on AWS Global Cloud Infrastructure, which it describes as secure, extensive and reliable. Thomson Reuters maintains rigorous accuracy through expert validation.